**My sister and I both want Claude on our phones, but she has an iPhone and mine runs Android. Someone told me there's only an Apple version. Am I out of luck?**

You were told wrong, and both of you are covered. Anthropic offers Claude for iOS, which is the one for your sister's iPhone, and Claude for Android, which is the one for your phone. Each counts as its own interface for accessing Claude.

These two mobile options sit next to three others: Chat at claude.ai, Claude Desktop, and the Claude Console / API. For the two phones you describe, the names to look for are Claude for iOS and Claude for Android.